A freelance translator speaks a prompt in Tagalog into the Claude app on her Android phone, sends it, and then sees a question asking how it went. She wonders whether something failed or whether she tapped the wrong control. Nothing is wrong. She was using dictation, the feature in Claude for iOS and Android that turns speech into a written prompt, and after a person dictates in some languages, Anthropic may ask how the dictation went. Tagalog is one of the supported languages, and like every dictation language other than English it is in beta. Her prompt still appears as text in the chat window, and Claude still replies to it in text.